**What phrasing triggers the Legal Builder Hub customize skill?**

The description of the `customize` skill in Anthropic's claude-for-legal repository lists five example phrases that it is meant to respond to: "change my [thing]", "add a registry", "update my profile", "edit my config", and "customize". In the first phrase, the bracketed part stands for whatever setting you have in mind. All of these point at the same job, which is adjusting a single part of an existing Legal Builder Hub profile without re-running the cold-start setup interview. You can also invoke the skill directly by typing `/legal-builder-hub:customize`.